SEP-2567 (created 2026-03-11) gives two reasons for discouraging process-lifetime state, meaning state held in memory for as long as the server process runs, in stdio Model Context Protocol (MCP) servers. First, the scope is undefined: the host decides whether a process corresponds to one conversation, one application launch or something else. Second, a server built on that state cannot offer equivalent behavior over HTTP, where there is no process per client.